**Red, yellow and check marks for misclassification risk**

To see where a planned working arrangement departs from the label a company wants for it, factors are sorted into three groups. A 🔴 factor conflicts with the intended classification, cites the specific researched test language, and signals significant misclassification risk if the engagement proceeds as described. A 🟡 factor is a weak spot that does not disqualify alone yet raises risk alongside other factors. A ✅ factor supports the intended classification. This comparison of intended structure with test results is the gap analysis, ranked as the most important output by the worker-classification skill in Anthropic's claude-for-legal repository.